A bike-share operator is writing an alert that fires whenever something in the transcripts folder of its bucket is deleted. The bucket backs a Claude-based rider-help assistant, and the on-call engineer wants setup probes kept out of the alert.

Those probes have a folder of their own. In the Enterprise Frontier Safeguards (EFS) CloudFormation template for a customer-held Amazon S3 bucket, the transcripts role accepts a setup-check source identity, `anthropic-efs-transcripts-check`. Sessions under it are confined to `transcripts/test-setup/*`, where they may:

- write a probe with `s3:PutObject`;
- list versions with `s3:ListBucketVersions`;
- remove objects with `s3:DeleteObject` and `s3:DeleteObjectVersion`.

A probe write must request SSE-KMS encryption (`aws:kms`) with the stack's key and include `If-None-Match`. Excluding `transcripts/test-setup/` from the alert filters out everything this identity can delete, since it has no grant elsewhere under `transcripts/`.